`credentialHelper` holds exactly one path in each Claude Desktop on 3P plugin marketplace entry. The path points to the executable that prints the marketplace's credential. Where device management delivers the configuration, each operating system's path goes in that system's profile or registry policy. In the Enterprise Admin Console, each group of users gets its own marketplace list through per-group permission policies. The helper belongs in a folder that only administrators can change, such as a folder under `C:\Program Files` on Windows.